Support staff for an aquarium-care chatbot occasionally flip a debug switch on a live conversation to change how much of Claude's reasoning they can read. The same release also writes out a setting that the code used to leave implicit, using its default value. The developer fears that both will force the long chat to be processed again from scratch.

Neither does. The debug switch changes the thinking `display` value on the Claude API, and prompt caching keeps tools, system prompt and messages across a `display` change. Setting a value to its default is treated the same as making no change, so all three stay cached there too. The edits to watch are different ones: a new `thinking.type`, a new `budget_tokens` or a different top-level effort should be planned for as invalidating the whole cache.